Three recurring chores fill the calendar of a systems administrator at a brewery-supply wholesaler: refreshing keys on a schedule, reviewing how each key has been used, and withdrawing a vendor's permission when a project ends. The company's order-summary tool runs on Claude Platform, and he wants those chores to cover Claude's stored data too.

Customer-managed encryption keys (CMEK) make all three possible. He creates the key in the company's AWS KMS, Google Cloud KMS, or Azure Key Vault, Anthropic encrypts certain data at rest with it, and the key never leaves the company's control. That control is what lets him rotate the key, audit its use, and remove Anthropic's access. It also carries consequences: Anthropic can no longer decrypt protected data within about an hour of the key being disabled, and cannot recover it if the key is deleted.